The aquarium-care app that Priya maintains streams Claude's replies, and it already has working code that pieces together calls to her own tank-log lookup as they arrive. Now that she is adding web search, she has blocked out time to write a second parser for it.

She can reuse the first one. Web search is a server tool, meaning the Claude API runs it, and each call appears as a `server_tool_use` block. When Claude calls the tool directly, that block streams in the normal server-sent events (SSE) flow with the same pattern as a client `tool_use` block:

```text
content_block_start
input_json_delta
input_json_delta
...
```

One `content_block_start` event opens the block, and `input_json_delta` events follow it. Her handler can tell the two kinds apart by block type, or by the `srvtoolu_` prefix on a server call's `id`. This pattern covers direct calls by Claude.